# Planning memo: Claude Mythos 5.1 with adaptive thinking in Managed Agents

**To:** the research-agent team
**Subject:** which cloud platform fits our plan

We want Claude Mythos 5.1 to run a multistep research agent, and we planned to build it on Managed Agents. Adaptive thinking, where Claude chooses on each request whether and how long to reason, is always on in Managed Agents. Choosing a platform takes two checks, one for the model and one for the API.

**Model check.** Claude Models on Google Cloud (Google managed) and Microsoft Foundry (hosted on Anthropic) both pass. Through the Messages API, each supports adaptive thinking on Claude Mythos 5.2, Claude Mythos 5.1, and Claude Mythos 5, and also on Claude Fable 5.2, Claude Fable 5.1, and Claude Fable 5.

**API check.** Both of those platforms fail for our plan.

- Google-managed Google Cloud lists adaptive thinking for the Messages API only.
- Foundry has no Managed Agents listing for adaptive thinking under either host, Anthropic or Azure. Each shows the Messages API.
- Claude Models on Google Cloud (Anthropic managed) lists both the Messages API and Managed Agents, and Claude Mythos 5.1 is on both of its lists.

**Recommendation.** Use the Anthropic-managed Google Cloud option if we keep Managed Agents. If we prefer Google-managed Google Cloud or Anthropic-hosted Foundry, we write our own tool loop on the Messages API. That code has to handle responses with and without thinking blocks.

**A difference between the APIs.** The data-handling eligibility for adaptive thinking names a single endpoint, `/v1/messages`. It covers HIPAA and zero data retention, with restrictions on the latter for Covered Models. No other endpoint is named, so we shouldn't read those statuses as describing Managed Agents.